# Questions and Answers: Valuation Charts and Outside Data in initiating-coverage

These questions concern Task 4 (Chart Generation) of the initiating-coverage skill in the equity-research plugin of Anthropic's GitHub repository anthropics/financial-services.

**How many charts does the Valuation section of the report hold?**
It holds seven. They are chart_28 DCF Sensitivity Heatmap, chart_29 DCF Valuation Waterfall, chart_30 Trading Comps Scatter Plot, chart_31 Peer Multiples Comparison, chart_32 Valuation Football Field, chart_33 Price Target Scenarios and chart_34 Historical Valuation Multiples. DCF is short for discounted cash flow, and comps are comparable companies.

**Which of those are non-negotiable?**
Two of them carry the mandatory mark. The DCF Sensitivity Analysis in chart_28 must be a 2-way heatmap, and the Valuation Football Field in chart_32, which is built from the calculated valuation ranges, must be a horizontal bar chart.

**Are there mandatory charts outside the Valuation section?**
Yes, there are two more, bringing the total to four. Revenue by Product/Segment (chart_03) is drawn as a stacked area chart, while Revenue by Geography (chart_04) is drawn as a stacked bar chart.

**Does a valuation chart draw on external market data?**
One is linked to it. Historical valuation multiples feed chart 34, and the skill lists that data as optional.

**What other outside data does Task 4 use?**
Chart 01, which shows stock price performance, relies on historical stock price data. Yahoo Finance and Bloomberg are the named providers, and similar sources may be used when the data has to be gathered.